**I added one CIDR to `upstream.allowed_ips` so my Claude Platform MCP tunnel proxy could reach a new server. Now my other servers on 10.x addresses are rejected. Isn't the list additive?**

It isn't. Setting `upstream.allowed_ips` replaces the proxy's RFC1918 default instead of extending it. With only your new CIDR listed, the built-in private ranges no longer apply, which includes `10.0.0.0/8`.

In MCP tunnels (research preview), the list has to include the private ranges that your other upstream MCP servers use. Restore them in `config/mcp-proxy.yaml`, and keep your new CIDR as one more entry:

```yaml
upstream:
  allowed_ips:
    - 10.0.0.0/8
    - 172.16.0.0/12
    - 192.168.0.0/16
```